**Where do I find the keys to verify the signature on a Claude Managed Agents workload authorization grant?**

Discover them from the customer issuer, the Anthropic URL that identifies the organization running the agents. For these grants (short-lived JWTs sent to your token endpoint; beta, available by request), your authorization server works in this order:

1. Confirm that the grant's `iss` matches a customer issuer you stored. Fetch no keys before this succeeds.
2. Read `/.well-known/openid-configuration` under that issuer URL.
3. Check that the document's `issuer` field equals the URL.
4. Download the keys from its `jwks_uri`.

Then verify the signature with the key that the grant's `kid` header identifies.